**Troubleshooting: Something Is Missing for a Member in a Claude Enterprise Custom Role**

These entries cover Claude Enterprise members whose role is set to "Custom," meaning their permissions come from the custom roles assigned to their groups.

**Every permissioned feature is greyed out or hidden.** Look at the member's groups. Someone set to "Custom" who belongs to no group holds no custom role permissions. Add the member to a group that is assigned to a custom role.

**The member signs in and lands on a settings page, with no chat.** Chat has been switched off for their role. It is on by default in all custom roles, so this happens only after someone intentionally toggles it off. Other products that the role grants, such as Cowork or Claude Code, can still be reached from the settings page and from the relevant apps.

**A model is absent from the model picker.** There are two possible causes. The model may be disabled for the whole organization under Organization settings > Models, or none of the member's custom roles grant it. An organization-level disable affects everyone, Owners and Admins included, so a model that an Owner also cannot see points to that setting.

**Parts of Organization settings are not there.** This is expected. A custom-role member sees only the sections that their permissions cover, and the rest are hidden entirely.

**A fix was saved, but nothing looks different.** Role changes may take up to 15 minutes to take effect. Wait out that window and have the member refresh their browser before changing anything else.